**Keyword research in the Helium 10 Claude plugin: which tools?**

Five tools on the Helium 10 plugin's Claude marketplace listing deal with keywords:

- `analyze_keywords`
- `get_keywords_by_asin`
- `get_keywords_by_keyword`
- `get_keywords_new_suggestion`
- `get_keywords_rank_history`

The listing gives these as names only, without parameters or individual descriptions. They line up with two of the uses Helium 10 advertises for the plugin, namely querying keyword and ASIN data and drawing insights from rank tracking. Going by the names, one lookup is by ASIN and another by keyword, while `get_keywords_rank_history` concerns rank history. All of them sit behind the plugin's requirement of an active Helium 10 Diamond plan.